**My agent's history is filling up with old tool output. Can the API clear it?**

*After fifty turns or so, most of the transcript is search results nobody needs anymore. I'd like to drop them without mangling the conversation.*

Context editing, a beta feature of the Claude API, is made for this. As a long-running agent accumulates turns, it clears stale tool results and thinking blocks from the transcript. It suits the case where old tool outputs are no longer relevant and you want a lean transcript that keeps its conversation structure. Your spent search results fit that description. Check first that they really are finished with, because cleared content is removed and nothing replaces it. The beta is `context-management-2025-06-27`.